**Non-default `temperature`, `top_p`, or `top_k` and watermarking**

Changing `top_k`, `top_p`, or `temperature` from its default in a request to Claude Haiku 4.5, Claude Sonnet 4.5, Claude Opus 4.5, or Claude Opus 4.6 can produce output that lacks Anthropic's mark for AI-generated text. That mark is the text watermark, which Anthropic announced for these four models on November 16, 2026. It applies on supported platforms, listed in the Claude Help Center article "How Claude marks AI-generated content."